# Troubleshooting: "my logs show POST for calls that create nothing" (Anthropic Python SDK, organization resources)

**Symptom.** An admin tool built on the Anthropic Python SDK logs POST requests under /v1/organizations/plugin_marketplaces and /v1/organizations/telemetry_destinations, although its author expected POST only from `create`.

**Cause.** Updates, validations and tests also use POST. The path identifies the method.

| POST path under /v1/organizations | Method under `client.organization` | Returns |
|---|---|---|
| /plugin_marketplaces/{marketplace_id} | `plugin_marketplaces.update(marketplace_id, **params)` | `PluginMarketplace` |
| /plugin_marketplaces/validate_archive | `plugin_marketplaces.validate_archive(**params)` | `PluginMarketplaceValidationReport` |
| /plugin_marketplaces/validate_repository | `plugin_marketplaces.validate_repository(**params)` | `PluginMarketplaceValidationReport` |
| /telemetry_destinations | `telemetry_destinations.create(**params)` | `TelemetryDestination` |
| /telemetry_destinations/{destination_id} | `telemetry_destinations.update(destination_id, **params)` | `TelemetryDestination` |
| /telemetry_destinations/{destination_id}/test | `telemetry_destinations.test(destination_id)` | `TelemetryDestinationTestResponse` |

Of these six rows, only the fourth is a `create` call.

**If the tool was meant only to read.** Switch to the GET methods. For marketplaces, `retrieve(marketplace_id, **params)` uses the same path as `update` and returns a `PluginMarketplace`, and `list(**params)` on /v1/organizations/plugin_marketplaces returns `SyncPageCursor[PluginMarketplace]`. For telemetry destinations, `retrieve(destination_id)` returns a `TelemetryDestination` from the path that `update` uses, and `list(**params)` on /v1/organizations/telemetry_destinations returns `SyncPageCursor[TelemetryDestination]`.

**Log-parsing trap.** A pattern that treats the segment after /plugin_marketplaces/ as a marketplace ID will misread `validate_archive` and `validate_repository`, which are fixed path segments.

**If a DELETE appears.** On /v1/organizations/telemetry_destinations/{destination_id}, it comes from `delete(destination_id)`, which returns `DeletedTelemetryDestination`.